**A conversation before the first deployment**

Two engineers were planning how their build service would use self-hosted Claude Managed Agents.

"How do we get in?" Priya asked.

"Our Anthropic account team takes the request," Tomas said. "If one of our Claude Console organizations already has access and you're a member, sign in and switch to it."

"Then I'll write a small client that downloads whatever the agent leaves in its working directory. Which endpoint lists that?"

"There isn't one. The agent keeps its files in the sandbox's working directory, `/workspace` on Kubernetes and Docker Compose, and no API serves it. We first have to decide what runs the sandboxes."

"Suppose it's Kubernetes."

"Then input arrives as Git repositories attached to the session, and output leaves when the agent uploads it or runs `git push`. Docker Compose is the same. On both, the Files API is a second route: it attaches files to a session and lets us download the session's outputs."

"And if we start a worker on our own build machine?"

"We handle the directory ourselves. The files have to be in the working directory before we send the message, and we read the results from it afterward."

Priya considered a third option. "We could also start a container for every session."

"In that case we stage that session's files in a directory and mount it as the working directory. We collect the output once the container exits."

"Our inputs are all in Git already," she said. "Kubernetes with attached repositories, and the agent pushes its results."